**Helpers that you never have to create**

Work in a Claude Managed Agents (beta) session can go to helpers that nobody saved in advance. The session's agent can define one as it delegates, and so can a dynamic workflow (a background program that runs many agents), which also composes a system prompt for each helper it defines. Model, tools, MCP servers, and skills come from the agent that the session runs. These on-the-spot helpers are inline agents, controlled by `inline_agents` in a `multiagent_20261001` block; Amazon Bedrock does not support that block type.